A clothing wholesaler's data analyst knows that each shirt comes in many sizes and colors and that prices vary by account. She wonders how a new agent learns this. The domain question in `/scaffold-commerce-agent` (commerce-builder Claude Code plugin, repository anthropics/commerce-agents) sets `domain_search_notes` and `domain_rules`, then asks about the catalog's shape. It covers whether items are sold with options and how the platform models them: parent and child records, rows linked by a group key, or a product shell with variants. It asks for the largest family's variant count, whether a price depends on the request (dates, a store, an account), and whether an item comes from several sellers. For a merchant agent, it asks which figures, such as traffic or unit cost, the platform cannot supply.

She should answer, since the default is no options, one price per item, and every figure available.